"Research Similar Clinical Protocols and Evidence" is Step 1 of the Clinical Trial Protocol skill, a Claude Code skill in Anthropic's GitHub repository anthropics/healthcare that generates preliminary clinical trial protocols for medical devices or drugs. The step is defined in the file `references/01-research-protocols.md`. Its stated purpose is to research three kinds of material: similar clinical trials, FDA guidance documents and published protocols. What it finds is meant to inform the development of the clinical protocol.